The incumbent in a model×effort walk is the model and effort pairing that currently holds the lead in an eval-driven search for a cheaper Claude app configuration. Each pairing of model and effort level is called a cell. The incumbent becomes the final answer when two things are true together: every cell not yet probed projects a cost equal to or above the incumbent's, and the walk's extension trigger is quiet. The walk is over at that moment, and nobody has to impose an outside cutoff on it.